**Wildcards in Claude Code's sandbox path lists**

Claude Code's sandbox limits which paths sandboxed commands can read and write, and the `sandbox.filesystem` setting adjusts those limits through arrays of paths: `allowWrite`, `denyWrite`, `denyRead`, `allowRead`, and `ask`. The wildcards `*`, `?`, and `**` work in these lists on macOS. On Linux and WSL2 they work in fewer places, and the rule depends on whether the entry governs reads or writes.

*Read entries.* In `denyRead`, `allowRead`, and `ask` entries for reads, Linux and WSL2 accept a trailing `/**`, so `~/build/**` covers the same directory as `~/build`. Every other wildcard works only when it comes after the first directory name of the entry's full path. Take `~/keys/*.pem` with a home directory of `/home/alice`. Its full path is `/home/alice/keys/*.pem`, the first directory name is `home`, and the `*` follows it, so the entry works.

By the same test, `/**/*.pem` fails. No directory name precedes the wildcard, so in `denyRead` on Linux and WSL2 it covers nothing and blocks no reads. The working form starts with a top-level directory, as in `/srv/**/*.pem`, and each top-level directory needs its own entry.

*Write entries.* The rule is narrower for `allowWrite`, `denyWrite`, and `ask` entries for writes. A trailing `/**` is the only wildcard that Linux and WSL2 support there. The entry `./src/*` covers only a file or directory in `src` whose name is literally `*`, and it covers nothing when no such path exists. Write `./src` to cover everything under `src`, or list each path separately.